The advisor tool's `caching` field, which caches the advisor model's transcript across calls in the Claude API (beta), is meant to stay fixed for an entire conversation. Switching it off and on partway through leads to cache misses. There is a second risk: the field lives in the tool definition, so every toggle counts as an edit to `tools`, and that edit can cause the next request to return a 400 error.